**Two places to manage one credential**

A Claude Tag Bundle holds credentials, which are secrets that Claude Tag applies to Claude's requests to matching hosts. They can be managed in two places. People work in claude.ai, and programs use the Claude Tag API, which is in beta and open to Claude Enterprise organizations only. The two don't have equal reach, and the `read_only` Boolean on each credential marks the boundary. When it's `true`, the API can read the credential, but only a person in claude.ai can change or delete it.

The flag describes management rights through the API. It's not a statement about what Claude can do, so it shouldn't be read as "Claude may only fetch data with this secret".

Three conditions set the flag:

1. **Type.** The API can add four values of `auth.type`: `bearer`, `basic`, `gcp_service_account_key` and `oauth2_jwt_bearer`. Anything else, such as `aws_sigv4` or `oauth2_authorization_code`, can be read through the API but is edited and removed in claude.ai.
2. **Settings.** The credential carries a setting that the API doesn't have.
3. **State.** Claude can't use the credential, because it's awaiting approval or isn't enabled in claude.ai.

The boundary can move after creation. A credential that a program added with `POST /credentials` starts out as something the API manages, yet a later change in claude.ai can turn it read-only. From then on the API can't rotate its secret. Automation therefore can't treat "we created it" as proof that it can still update it, and should look at the current value of `read_only`.